**Recipe: export each subagent's history, then archive its thread (Claude Managed Agents)**

*Goal.* After a multiagent session in Claude Managed Agents (beta) has done its job, save a separate event log for every subagent and archive the threads.

*Background.* A session thread is the event stream of one subagent. Threads hang off their session in the URL, `/v1/sessions/{session_id}/threads/{thread_id}`, so every thread-level request names the session as well as the thread.

*Method.*

1. Collect the thread IDs from `GET /v1/sessions/{session_id}/threads`. The listing is paginated; read it to the end so that no subagent is skipped. The SDK call is `client.beta.sessions.threads.list` in Python and TypeScript, or `client.Beta.Sessions.Threads.List` in Go.
2. Optionally look at one thread before exporting it, using `client.beta.sessions.threads.retrieve` (Go: `client.Beta.Sessions.Threads.Get`).
3. For each ID, page through ListThreadEvents, `GET /v1/sessions/{session_id}/threads/{thread_id}/events`, and write the events to your log. This operation returns past events, which is what an export needs. Python and TypeScript expose it as `client.beta.sessions.threads.events.list`.
4. Archive the thread with `client.beta.sessions.threads.archive` (Go: `client.Beta.Sessions.Threads.Archive`). The request behind it is ArchiveThread, `POST /v1/sessions/{session_id}/threads/{thread_id}/archive`.

*Variation.* To watch a subagent as it works, use StreamThreadEvents in place of step 3. It streams one thread over server-sent events (SSE) from `GET /v1/sessions/{session_id}/threads/{thread_id}/stream`, and its Python and TypeScript method is `client.beta.sessions.threads.events.stream`.

*Header note.* Raw HTTP requests need `anthropic-beta: managed-agents-2026-04-01`; the SDK adds it for `client.beta.sessions.*` calls.